FutureHouse is a small nonprofit in North America that works on advancing research automation in the life sciences. Anthropic's customer case study on the organization describes how it uses Claude, accessed through the Claude Platform, to power an ecosystem of AI agents. Those agents help scientists navigate complex literature, generate hypotheses, and accelerate the pace of biological discovery.